SEP-985, titled "Align OAuth 2.0 Protected Resource Metadata with RFC 9728", is a Standards Track proposal for the Model Context Protocol (MCP), created on 2025-07-16. It described itself as fully backward-compatible: it kept the existing WWW-Authenticate header mechanism and added a fallback at a path MCP already defined. The proposal reached Final status, which makes it a historical record of the design as accepted. Protocol changes made after finalization do not appear in it, so the current MCP specification and its changelog hold the authoritative requirements.